The app's review sets the timing for a repeat connector review request in sign-up from your connector, the beta feature that lets Claude offer **Continue with Claude** to people adding your connector. When a change to your live server's OAuth app starts a review, your open connector review request is canceled and its connectors return to **Test link only** or **Not approved**. Request the connector review again after the app's review ends, not while it is still running.